An operations risk analyst is filling in a review of a new statement-checking agent. One line asks which component actually opens the incoming files and what that component is able to do afterward.

For the Statement Auditor managed-agent template in anthropics/financial-services, the answer is `statement-reader`. The template audits pre-generated LP statements, treats them as untrusted, and splits its work across three isolated tiers. Of the three, `statement-reader` is the only one that touches untrusted documents. Its tools are `Read` and `Grep` only, and it has no connectors. It lacks the `Write` and `Edit` tools, which belong to `flagger`, and it lacks the read-only `nav` connector, which belongs to the `reconciler` / Orchestrator tier. Neither of those two tiers touches the untrusted documents.